**Reading, changing or removing one organization webhook endpoint (Go)**

Once you hold the ID of an organization webhook endpoint, the path /v1/organizations/webhooks/{webhook_endpoint_id} serves three purposes. A GET reads the endpoint, a POST modifies it, and a DELETE removes it. The matching beta methods in the Anthropic Go SDK are `client.Beta.Organization.Webhooks.Get`, `.Update` and `.Delete`. All three have the same argument order: context, endpoint ID string, params struct. A deletion yields a value of type `*anthropic.BetaDeletedOrganizationWebhookEndpoint`.

```go
var query anthropic.BetaOrganizationWebhookGetParams
endpoint, err := client.Beta.Organization.Webhooks.Get(ctx, webhookEndpointID, query)

var params anthropic.BetaOrganizationWebhookUpdateParams
endpoint, err = client.Beta.Organization.Webhooks.Update(ctx, webhookEndpointID, params)

var body anthropic.BetaOrganizationWebhookDeleteParams
deleted, err := client.Beta.Organization.Webhooks.Delete(ctx, webhookEndpointID, body)
```